`error.details.error_code` is the field where the Claude Tag API puts a code naming the cause of a failed request. The API, in beta for organizations on a Claude Enterprise plan, lets your own systems manage bundles, which hold what Claude needs and get attached to Slack channels, through endpoints under `https://api.anthropic.com/v1/organizations/claude_tag`. Values include `api_key_scope_missing`, for a key without the needed scope, and `bundle_limit_exceeded`, for an organization with 400 or more bundles. Only some errors fill this field, so error handling has to cope with its absence. A `404` can arrive with no code at all.